Before letting people reach an LLM gateway with their work accounts, an administrator should check three things. Can the gateway validate JSON Web Tokens, as Azure API Management, Envoy, Kong, and LiteLLM can, and does it meet the gateway requirements? Is there admin access to register a new application in Okta, Microsoft Entra ID, or a different OpenID Connect provider that works without a client secret? Can the existing MDM deliver managed configuration to user devices? All three answers must be yes to set up single sign-on between Claude Desktop and the gateway.